The customer's key, where an Enterprise Frontier Safeguards (EFS) customer uses one, is attached by the platform to the linked workspace, which is the workspace tied to that customer's user profile. Timing is flexible: the key can ride along in the Admin API request that attaches the bucket, or it can follow in a subsequent request. The restriction covers the interval before attachment. Nothing may be sent through the workspace during that time, and test requests are no exception.